**What a browser element lookup needs in the Claude Messages API**

Only one value is mandatory when asking the Claude Messages API's browser toolset to locate elements on a page: a string describing, in natural language, the element or elements wanted. It goes in `query`. A second value, `tab_id`, may be supplied as a string, set to null or left out, because it is optional. Together these two fields form the input of the `find` action, an object called `BrowserFindInput`.

```json
{ "query": "add to cart button", "tab_id": null }
```